A comic-book studio's developer reuses the proxy template from the company storefront for a new lettering assistant. The template collects each incoming request in full before passing it along. Artists will soon send large page scans this way to an agent on the studio's self-hosted Claude Managed Agents server, and the developer wonders whether that behavior can stay.

It should be switched off. The behavior is called buffering, and a proxy that passes Files API uploads to a self-hosted server should have buffering turned off for `POST /v1/files`. The Files API, in preview on self-hosted servers, stores a scan once so that messages can refer to it by ID, and proxies in front of it must allow large, slow uploads.

While editing the template, the developer should also allow 500 MB bodies, allow requests that last 50 minutes, and set an idle timeout longer than 10 minutes.